**`handle_callback` in Python: checks before the code is read**

`handle_callback` is a Python function for the Sign in with Claude (beta) redirect. `stored` holds the values saved in this browser's session when the sign-in began, and `params` holds the callback's query parameters. It tests `state`, then `iss`, then `error`, and reads `code` last. The token exchange follows these lines.

```python
import secrets

def handle_callback(stored: dict, params: dict) -> str:
    if not secrets.compare_digest(
        params.get("state", "").encode(), stored["state"].encode()
    ):
        raise ValueError("state does not match")  # redirect to your error page
    if params.get("iss") != "https://identity.anthropic.com/users":
        raise ValueError("iss does not match")  # redirect to your error page
    if "error" in params:  # for example access_denied
        raise PermissionError(params["error"])
    code = params["code"]  # single-use, expires after 5 minutes
```